A new buyer is writing her own renewal request for Claude Cowork and wants to know which parts of Claude Academy's vendor negotiation prompt to keep. Four choices make it work.

First, it names the table columns: clause, current, proposed, our position. Nothing slips through, and Legal can scan the table in two minutes. Second, it requests a ranked shortlist of three asks, ordered by value, so she enters the call knowing what to trade and what to hold. Third, it demands the decision point, because the brief is not done until it says when she would leave the table. Fourth, the argument is grounded in her own spend data, so it rests on her numbers and not the vendor's slide. In practice she keeps those three requests in her wording and puts her usage export in the working folder.